A staging deployment that warms a prompt may do nothing for production traffic, even when both send identical bytes to Claude. That happens if they run in separate workspaces on the Claude API, Microsoft Foundry or Claude Platform on AWS, where each workspace writes and reads entries of its own and the combined hit rate falls. On Google Cloud and Amazon Bedrock the boundary is the organization, and no platform lets entries cross between organizations. This scoping rule is the cache isolation of Claude prompt caching.